A property-listing writer repeats the agency's style rules after every lookup, hoping Claude Sonnet 5.5 stays on brand. Agents can also add remarks like "mention the balcony" while it works. The model has begun questioning whether those remarks are real.

Both design choices deliver text immediately after tool results, and either can lead Claude Sonnet 5.5 to suspect prompt injection, meaning hostile instructions smuggled in through content it reads. Instructions or context added on every step can put text there on every tool call. Messages that users send partway through a multistep turn land in the same spot.

An occasional one-turn reminder shows up far less often than per-step text. Should such a reminder still draw the suspicious reaction, the developer sends it less often. Agents' remarks go in the user message as a text block following the last `tool_result`.